`x-should-retry: false` outranks the status code on a failed Delete project call in the Compliance API. If the header is present after a Claude Enterprise organization tries to delete a project in claude.ai's new projects experience, the call should not be repeated. It is the first retry rule to check, so it overrides both the backoff rule for 5xx responses and the `retry-after` rule for 429 responses.